**I expected `user_consent_recorded` with a null org to show up for our parent key, like other account events in the Compliance API. Am I filtering wrong?**

Your filter isn't the cause. The Activity Feed handles consent activities by one rule: `user_consent_recorded` and `user_consent_revoked` are returned only if the activity has an `organization_id`. One that lacks it stays out of the response.

The recording date makes no difference. An old consent activity without an organization is withheld just like a new one, so widening the `created_at` window won't surface it. This differs from account-level types such as `account_deleted`, which a parent organization key can read with a `null` `organization_id`.